`recording.completed` is the Zoom webhook event signalling that a cloud recording is ready, and `user.created` is the one signalling that a new user was added. Both are included in the list of common events in the `setup-zoom-webhooks` skill, which belongs to the partner-built Zoom plugin in Anthropic's anthropics/knowledge-work-plugins repository. In that skill's Express.js handler, the event name is read from the `event` field of the JSON request body.